# How to run Claude Tag's gateway check after skipping it

An admin may have connected a gateway in Claude Tag's **Federated agent access** by selecting the **Skip the check** option, entering a **Reason for skipping**, and clicking **Connect without the check**. That route is meant only for a gateway that wasn't yet reachable from the internet or couldn't yet accept a token for the **Control subject**, never for one that might accept tokens for a subject outside the organization. Running the check afterward means removing the gateway and connecting it again. You need to be an organization Owner, or an admin with full Claude Tag management permission.

1. **Remove the gateway.** In the **Gateways** table, click **Remove** in its row, then confirm with **Remove gateway**. Claude stops using it immediately.
2. **Expect a gap.** The connection that relied on the gateway remains in its bundle but doesn't work. Until the gateway is registered again, Claude reports:

   ```
   request blocked: this credential's audience isn't registered as a gateway for this organization
   ```

   Like every message that begins "request blocked", this one arrives with HTTP 403 and is a deliberate refusal. Asking Claude to retry changes nothing, unlike a 503, which is temporary.
3. **Connect it again.** Click **Connect a gateway** in the **Gateways** section, enter the same address as before, and click **Run check and connect**.
4. **Review the bundle step.** Registering the address brings the existing connection back to life, and it is still in its original bundle. The step lists only bundles that don't already contain the gateway, so the original one isn't offered.